Every week a property manager uploads lease documents into an AI chat one at a time, then carries the replies back into her own files by hand. She would prefer the assistant to work where the files already sit. Claude Cowork, which runs in the Claude desktop app, is built around that reversal. In chat, the user brings work to Claude; in Claude Cowork, as Austin Lau of Anthropic put it in his June 3, 2026 article, "you bring Claude to your work." The user points it at a folder on their computer, connects it to the apps they already use, and tells it what they want done. Lau sums up the pattern this way: "With Claude Cowork, you describe an outcome, step away, and come back to finished work."